**Keeping a Claude Code conversation in native terminal scrollback**

People who want to scroll through a Claude Code conversation with their terminal's own scrollback can decline the fullscreen renderer, which draws on the alternate screen. An opt-out for that renderer shipped in version 2.1.132 on May 6, 2026. It takes the form of an environment variable, `CLAUDE_CODE_DISABLE_ALTERNATE_SCREEN`, given the value `1`:

```bash
CLAUDE_CODE_DISABLE_ALTERNATE_SCREEN=1 claude
```